Three lookups run one after another inside a podcast network's prompt reviewer: a keyword pass, a call to an internal classifier, and a database write. It feels fine with five testers, and the developer is asked whether the whole company can go on it next week.

The reviewer is an AI security server for Inference hooks, which only Claude Enterprise organizations can use. Under enforcement, its round trip is added to the latency of every governed request in the organization, so any slowness in that chain reaches each person using Claude. Two steps come before rollout: make the verdict fast, and load-test the server before a large organization depends on it.

Slowness can also become failure. An exchange that exceeds the verdict timeout (5,000ms by default) is a webhook failure, and the organization's failure handling setting applies instead of a verdict.